**Is there a way to work on my APIs by just talking to Claude?**

Yes. Swagger is listed in the Claude marketplace on claude.com under the tagline "Build, govern, and document APIs," and the listing carries an "Add to Claude" option for adding it. The listing describes Swagger as a way to work with your APIs and your documentation through natural conversation. The three verbs in the tagline match what the listing goes on to describe: building APIs from natural language, governing them by checking specifications against your organization's policies, and documenting them in portals that you can create, manage and publish.